`inputResponses`, the answers a client submits to a task's server-to-client requests, could travel on `tasks/get` in earlier drafts of SEP-2663, the Model Context Protocol (MCP) Tasks Extension proposal created 2026-04-27. One round trip would then have submitted answers and shown the resulting state. The accepted design dropped this for three reasons: a retried `tasks/get` could re-submit responses, the read path would have to share the write's eventual-consistency model, and intermediaries would find reads harder to cache or deduplicate. The proposal is Final and records the design as accepted; later protocol changes appear in the current specification.